**To see what versions a skill has in the Claude API, it's a GET on the skill's versions path, right?**

Yes. The Claude API's List Skill Versions endpoint is a GET request to this path:

```
GET /v1/skills/{skill_id}/versions
```

Replace the `skill_id` placeholder with the identifier of the skill, and the endpoint lists that skill's versions. The path ends at `/versions`, with no version segment after it. Adding a `{version}` segment gives `GET /v1/skills/{skill_id}/versions/{version}`, which is a different endpoint, Get Skill Version, and it retrieves one version instead of listing them. The list path is shared with Create Skill Version, which uses POST in place of GET.